The dashboard for a recruiting tool needs a small badge that shows what each job-description assistant is doing, and the developer wants the full set of states before choosing colors. A session in Claude Managed Agents, one stateful interaction with an agent, has four status values that follow this lifecycle:

```
rescheduling -> running <-> idle -> terminated
```

`running` means the agent is actively doing work. `idle` means it awaits input. The session moves from `idle` to `running` when it receives a new event, then back to `idle` when done, so the badge may alternate between those two many times as a recruiter sends edits. `rescheduling` follows a retryable error, and `terminated` is the irreversible end. Four badge styles cover every status value.